**Creating sessions from your laptop when Managed Agents runs through a cloud platform**

Checking queue stats and starting a session are calls made from the developer's machine, not from the worker host. With self-hosted sandboxes in Claude Managed Agents (beta), the credential for those calls depends on the platform. Through Claude Platform on AWS they use that platform's credentials, and through Claude Models on Google Cloud (Anthropic managed) they use that platform's credentials. In both cases the platform credentials stand in for a Claude API key.